**Preferred flow of the testdino-manual-runs skill**

The `testdino-manual-runs` skill in the TestDino plugin, which manages manual test execution runs, sets out a preferred flow of six steps:

1. `health`, if `projectId` is not known
2. `list_manual_runs`, to discover runs
3. `get_manual_run`, to inspect one run's metadata and rollup stats
4. `create_manual_run` or `update_manual_run`, for run-level metadata changes
5. `list_run_test_cases`, before changing any individual case
6. `update_run_test_case`, to assign a case, change its result or update elapsed time

Only the first step carries the condition about an unknown `projectId`.